**Q: We rewrote the prompt for our Claude-based spam classifier and eval accuracy went up. I've always treated higher accuracy as a clear win, so why is a colleague hesitating?**

Accuracy alone can't show how the gain was earned. The new prompt may have traded recall (the share of real spam caught) for precision (the share of flagged messages that are really spam). It may also have shifted the false-positive rate, which is how often legitimate messages get flagged. One number hides either movement.

Give each confusion-matrix metric its own column in the eval report: precision, recall, specificity and false-positive rate, next to accuracy. With the two prompts compared that way, the tradeoff is visible, and your team can decide whether missed spam or wrongly flagged messages matter more.